**Q: My load balancer already sends X-Forwarded headers, so the Claude apps gateway should be able to work out its own URL. Why won't it boot without `public_url`?**

The Claude apps gateway doesn't derive its origin from `X-Forwarded-*` headers, because clients can spoof them. You have to state the origin in `gateway.yaml` as `listen.public_url`, the externally visible `https://` origin. The gateway uses it to build the `redirect_uri` for your identity provider (IdP) and its discovery metadata. Boot fails without it unless `host` is a loopback address.

```yaml
listen:
  public_url: https://gateway.example.com
```

Enabling telemetry also requires `public_url`.